**Claude Platform on AWS: every call fails with a federation message**

*No request to Claude Platform on AWS succeeds. Each one comes back with "Outbound web identity federation is disabled for your account". Is this something I set per request in my code?*

It's an AWS account setting, so your request code isn't where the fix goes. When all requests to Claude Platform on AWS return `"Outbound web identity federation is disabled for your account"`, enable the feature with this command:

```bash
aws iam enable-outbound-web-identity-federation
```

Run it once for each AWS account. A team that uses Claude Platform on AWS from two accounts runs the command twice, one time in each, since enabling it in one account doesn't take care of the other.